**Code review: exit conditions in a PHP Managed Agents stream loop**

The submitted loop reads the event stream of a Claude Managed Agents session (beta) whose agent uses the `auto` permission policy:

```php
foreach ($stream as $event) {
    if ($event->type === 'session.error') {
        echo $event->error->message;
    }
    if ($event->type === 'session.status_idle') {
        break;
    }
}
$stream->close();
```

**Comment 1: idle is not always finished.** A `session.status_idle` event has a stop reason. When `$event->stopReason->type` is `requires_action`, the session is waiting for this client to respond, and leaving the loop abandons it. Break only for other stop reasons.

**Comment 2: nothing answers paused calls.** Under `auto`, a tool call for which the policy makes no determination is held for the client, as calls are under `always_ask`. The signal is an `agent.tool_use` or `agent.mcp_tool_use` event whose `evaluatedPermission` equals `'ask'`. The loop has to detect it and reply.

**Comment 3: termination is unhandled.** A `session.status_terminated` event is a second exit and needs its own `break`.

**Comment 4: read errors null-safely.** Use `$event->error?->message ?? 'unknown'`. Logging `$event->name` on `agent.tool_use` events would also show which tool ran.

Revised loop:

```php
foreach ($stream as $event) {
    match ($event->type) {
        'agent.tool_use' => print("\n[Using tool: {$event->name}]\n"),
        'session.error' => printf("\n[Error: %s]", $event->error?->message ?? 'unknown'),
        default => null,
    };
    if (in_array($event->type, ['agent.tool_use', 'agent.mcp_tool_use'], true)
        && $event->evaluatedPermission === 'ask') {
        // send an allow or deny confirmation for $event->id
    }
    if ($event->type === 'session.status_idle' && $event->stopReason->type !== 'requires_action') {
        break;
    }
    if ($event->type === 'session.status_terminated') {
        break;
    }
}
$stream->close();
```